# Four Rules for an Argument Section in the brief-section-drafter Skill

The litigation-legal plugin in Anthropic's claude-for-legal GitHub repository includes a skill called brief-section-drafter. A skill here is a file of instructions for Claude, and this one covers the first draft of one section of a legal brief. For the argument section, where a brief applies law to facts, the skill gives four rules of craft.

The first concerns the opening. The skill says to "Lead with the rule, not the facts," and it qualifies that instruction immediately: this is the usual order, and house style may differ. House style is the format, tone and citation style that the skill loads from the plugin's configuration file before drafting begins.

The second concerns scope. Each section carries a single argument. In the skill's words, "If it's really two arguments, it's two sections."

The third concerns the opponent. Claude is told to take on the best counterargument the other side has and not to hide from it. The skill's reasoning is about credibility with the court: "a brief that ignores the obvious counter is a brief the judge doesn't trust."

The fourth concerns parentheticals, the short explanatory notes placed in parentheses after a citation. The skill's rule is that "Parentheticals earn their space." The test is whether the note adds something that the citation alone does not. A parenthetical that fails this test is to be cut.